A market research agent runs dozens of searches and page fetches before it writes a competitor report. Each API response comes back stuffed with result blocks that Claude has already used, and the developer wrote a filter that strips them out before passing the response along.

Newer versions of the Claude API's web tools handle this on the API side. As of June 11, 2026, the web search tool supports `web_search_20260318` and the web fetch tool supports `web_fetch_20260318`. Both versions add a `response_inclusion` parameter, which drops consumed result blocks from the API response. It is meant for agentic workflows, where Claude works through many tool calls toward one result.

The developer moves the search tool to `web_search_20260318` and the fetch tool to `web_fetch_20260318`, then uses `response_inclusion` in place of the home-made filter. Neither version needs a beta header.